For working with field sales accounts through Claude, one marketplace listing names four tools that begin with "get" (`get_account`, `get_account_brief`, `get_account_by_external_id` and `get_accounts_in_area`), two that begin with "update" (`update_account` and `update_account_address`), and four others: `create_account`, `delete_account`, `list_accounts` and `search_accounts`. These ten are the account tools of Badger Maps (Standard), the Claude marketplace entry for the Badger Maps field sales platform.